# Code review: `x-mcp-header` annotations on an MCP tool

This review applies SEP-2243, a Final Model Context Protocol (MCP) proposal created 2026-02-04; the current MCP specification governs if it has since changed. Under the proposal, `x-mcp-header` sits in a property's JSON Schema and names an `Mcp-Param-{Name}` HTTP header that mirrors that tool argument on the Streamable HTTP transport.

The submitted `inputSchema` properties:

```json
{
  "region": {
    "type": "string",
    "x-mcp-header": "Region",
    "x-mcp-header-encoding": "base64"
  },
  "api_key": {
    "type": "string",
    "x-mcp-header": "ApiKey"
  }
}
```

**Blocking: remove the annotation from `api_key`.** A mirrored value can be seen by load balancers, proxies and logging systems. Server developers SHOULD NOT mark passwords, API keys, tokens or PII with `x-mcp-header`.

**Encoding would not rescue it.** Base64 is an encoding, not encryption, and it gives an `Mcp-Param-{Name}` value no confidentiality.

**Blocking: delete `x-mcp-header-encoding`.** That annotation illustrated "implicit encoding", an alternative that SEP-2243 considered and turned down. An intermediary without the tool schema could not tell whether to decode, and one static setting per parameter fits poorly when only some values need encoding. The accepted design signals encoding in the value itself, as `=?base64?{value}?=`.

**Request: document `region`.** Server developers SHOULD state which parameters appear as headers.

**On the other tools:** no change is needed. Servers may skip the extension entirely, and unannotated tools behave as before. The obligation falls on clients, which MUST support `x-mcp-header` when they implement the MCP version that includes it.

Revised:

```json
{
  "region": { "type": "string", "x-mcp-header": "Region" },
  "api_key": { "type": "string" }
}
```